**Finding out whether a migration dropped folders**

To learn whether folders went missing when Claude Desktop moved a user's work to Claude Enterprise, an administrator has two signals. The first is a warning in `main.log` with the text `left one or more folders unconnected`, which says how many folders were affected but not which ones. The second is the value `sessions`, `projects`, or both under `gaps` in the migration's status file. These signals exist only for migrations that ran on Claude Desktop 7.37095.0 or later, so an earlier migration may have left folders out while `gaps` stays empty.